Jonas has cloned a public code repository to design binders and has moved from the practice example to his lab's own protein. He wonders whether his structure and sequence files belong next to the example files, to be committed with everything else.

They do not. The sample README of the binder-gauntlet skill states that a user's own target files are never checked in to the anthropics/life-sciences repository. The public PD-L1 sample is handled in a similar way: nothing is redistributed, and `fetch-sample.sh` is meant to run from an empty working folder outside the repository, so that fetched files never end up in a commit. The quickstart keeps the two places apart:

```bash
git clone https://github.com/anthropics/life-sciences ~/life-sciences
mkdir ~/binder-run && cd ~/binder-run
```

Jonas keeps his target files out of `~/life-sciences`.